Three files decide how a furniture retailer's support chatbot gets scored: a script that sends the test conversations, a grader, and a small helper that the script executes. The team tracks them on a sticky note and wants the tuning loop itself to know which files make up the measurement.

The `/claude-api hillclimb` workflow, which repeatedly changes a Claude app and re-runs a fixed eval, has a place for this. During setup the user names the harness paths: the runner script, the grader, and any file the eval command executes. They are recorded in `_state.json.harness_paths`, written relative to the repository root.

All three files belong on the list, including the helper. The runner refuses to start if a listed file has changed since the user last ran it with `--approve-harness`, and that check detects changes only to the files it digests.